`storage.status.type` holds the lifecycle state of a customer-owned Amazon S3 bucket after the Python SDK retrieves it by ID in Enterprise Frontier Safeguards (beta). The value is `pending_configuration`, `available`, `active`, or `draining`.

```python
client = anthropic.Anthropic()

storage = client.beta.organization.external_storage.retrieve(
    "estrg_01SDCCSbTxrXDpWc1phhtcfK"
)

print(f"status: {storage.status.type}")
```

The call is an Admin API request, and it authenticates with the credentials used for setting up customer-owned storage.